**TypeScript tracing for Claude: just `@opentelemetry/api`, right?**

*Fresh project, no telemetry so far. I added that one package and stopped there.*

That's one of four. To trace with the Anthropic TypeScript SDK, start by getting the latest SDK:

```bash
npm install @anthropic-ai/sdk@latest
```

An application that doesn't use the OpenTelemetry SDK yet, like yours, then installs it with a console exporter, which prints spans:

```bash
npm install @opentelemetry/api @opentelemetry/sdk-trace @opentelemetry/context-async-hooks @opentelemetry/core
```

So you're still missing `@opentelemetry/sdk-trace`, `@opentelemetry/context-async-hooks` and `@opentelemetry/core`. The second command applies only when the OpenTelemetry SDK isn't in the app yet. A TypeScript project that already uses it runs only the first command.